**Deal Desk's folders compared: what you write and what you are given**

The Deal Desk workshop for Claude Managed Agents (in `anthropics/cwc-workshops`) is organized into four top-level folders that form two pairs.

*`starter/` and `solution/`.* These are the same Next.js app. The one difference is whether the route handlers under `app/api/` are filled in. In `starter/`, the UI, the event reducer and provisioning are complete, while the handlers are stubs marked with TODOs. The finished reference is `solution/`. One command shows the gap:

```bash
diff -ru starter/app/api solution/app/api
```

*`seed/` and `bin/`.* The first holds shared assets: agent and sub-agent definitions in `seed/agents/*.yaml`, the sandbox config in `seed/environments/research.yaml`, memory entries, fictional target CSVs and the outcome rubric. The second holds provisioning scripts that call the Managed Agents API once and record IDs in `.env`. They are idempotent, meaning that a repeat run is designed not to duplicate resources.

*Code to write.* Seven exercises fill in the stubs, in this order: list sessions (`sessions.list`), create a session (`sessions.create`, with agent, environment, resource mounts and vault), send messages and outcomes, retrieve a session (`sessions.retrieve`), bridge the event stream, confirm gated tool calls, and delete a session (`sessions.delete`).

*Code to read.* The fifth exercise, in `app/api/stream/[id]/route.ts`, pairs `sessions.events.list` with `sessions.events.stream` and emits server-sent events (SSE) to the UI. Several related pieces come finished: `lib/sse.ts` supplies the SSE encoder, dedup and error bridge; `lib/chat.ts` reduces events into chat messages; per-thread event streams exist already; and a route lists sub-agent threads through `threads.list`.